A developer at an event-catering firm built a quoting tool on the Claude API's Messages API, under an arrangement that leaves prompts unstored. The operations staff now want to do similar work in their spreadsheets with Claude for Excel, and they ask whether the same handling carries over.

The answer is no. The arrangement is zero data retention (ZDR), which prevents prompts and responses from being stored at rest after the API response is returned, except where needed to comply with law or combat misuse. Claude for Excel is not currently ZDR-eligible.

Standard Messages API calls to `/v1/messages` are ZDR-eligible, so the existing quoting tool remains the option for work that the firm wants under ZDR. The developer should tell the staff that Claude for Excel currently sits outside that arrangement.